**What has to happen on the Salesforce side so Claude Desktop can connect? I assumed I'd register it as a server-hosted agent, since Claude is a cloud service.**

That assumption leads to the wrong choice. In Salesforce's Headless Toolkit App, a Salesforce admin registers Claude Desktop as an agent that runs on each user's local machine, not on a provider's server. Enter this in the **Redirect URL** field:

```
http://localhost:53280/callback
```

The admin also activates the MCP server called **Salesforce** in the org. Salesforce's Set Up Your Org guide covers the registration, and its Activate MCP Servers guide covers the activation. For a production org, Salesforce requires usage-based billing before these steps, while a sandbox org doesn't.